**`/logout` and `claude auth logout`**

`/logout` and `claude auth logout` both remove your saved Claude Code login, which uninstalling the VS Code extension leaves on your computer. Type `/logout` in the extension's prompt box before you uninstall, or run the standalone CLI command at any time:

```bash
claude auth logout
```

The CLI uses the same saved login. Logging out also costs you your saved MCP server logins and plugin secrets.